"Evals for subjective, stateful agents" was a session at Code w/ Claude 2026, Anthropic's developer conference. It took place in San Francisco, USA, on May 7, 2026, and ran for half an hour, from 11:30AM to 12:00PM. Two speakers from Descript presented it: Yikai Zhu and Ajay Arasanipalai. The word "evals" in the title is short for evaluations.